**Adding a comment or question when returning tool output to Claude**

Developers sometimes want to say something to Claude in the same `user` message that returns tool output. Position decides whether the Claude API accepts it. The message below fails with a 400 error because its text leads the content array. Moving the text behind all results fixes it, as long as Claude's turn used only client tools. The first positions in the array are reserved for `tool_result` blocks.

```json
{
  "role": "user",
  "content": [
    { "type": "text", "text": "Here are the results:" },
    { "type": "tool_result", "tool_use_id": "toolu_01", "content": "15 degrees" }
  ]
}
```